**Where to get help with web search in Claude**

A person with a question about how Claude searches the internet, or who needs support with that feature of the Claude apps, has a designated place to go. For web search matters other than content removal requests, which have their own page, the Claude Help Center points to Online Safety Contacts, found at https://support.claude.com/en/articles/11174660-online-safety-contacts.